**Feature spec: a model picker for an ongoing Claude chat**

**Goal.** Users can change the Claude model partway through a chat and change it back.

**Background.** The backend resends thinking blocks, so preserved thinking applies: it determines which blocks from earlier turns the selected model can use. The feature is stable for `claude-fable-5-2`, `claude-fable-5-1`, `claude-mythos-5-2`, `claude-mythos-5-1`, `claude-opus-5-6`, `claude-opus-5-5`, `claude-sonnet-5-6`, `claude-sonnet-5-5` and `claude-haiku-5-5`. It is stable on the Claude API, Amazon Bedrock (`bedrock-runtime` included), Claude Platform on AWS, Claude Models on Google Cloud (Anthropic managed and Google managed) and Microsoft Foundry.

**Requirements.**

1. A selection updates the model ID. The next request carries the entire conversation.
2. Each chat has one history, whichever models have answered in it.
3. No code path removes thinking on a switch, because that is the only thing that makes a switch lose reasoning permanently.
4. For every pair offered, we record whether the target reads the other model's blocks. We don't assume that a more capable model does.
5. For every target, we confirm that our thinking type is accepted. One that isn't causes a 400 error.
6. The system prompt, tools and earlier messages are identical across models, except when the target doesn't accept system messages.

**Acceptance scenario.** A user starts on Claude Fable 5.1 and picks Claude Opus 5.5, which can't read Fable 5.1's thinking and replies without it. The user picks Fable 5.1 again, and it reads its earlier blocks together with the one from Opus 5.5. This works because a dropped block isn't a change to the conversation and the API leaves our messages as they are.